Reading the current user after joining a meeting in Client View, the full-page option of the Zoom Meeting SDK for Web, means looking at `res.result.currentUser` in a `success` callback. The Zoom plugin in Anthropic's knowledge-work-plugins repository shows this after a successful `ZoomMtg.join()`, directly following a call to `ZoomMtg.getAttendeeslist({})`, which is spelled with a lowercase "l" in "list". The function that delivers the user object is `ZoomMtg.getCurrentUser`.

```javascript
// success callback of ZoomMtg.join()
success: (res) => {
  console.log('Joined meeting');
  ZoomMtg.getAttendeeslist({});
  ZoomMtg.getCurrentUser({
    success: (res) => console.log('Current user:', res.result.currentUser)
  });
},
```